**Getting Claude to fix a mod change that failed to load**

After a change to a mod that Claude wrote during this Claude Code session fails to load, only the user can see the error in the transcript. Claude learns of it when the user copies the line into the next message along with the request for a fix. The wording, which follows the mod's name, also tells whether the old code still runs. It does with `This mod's change didn't load, so the earlier version is still running: <reason>.` It doesn't with `This mod didn't load, and the earlier version is no longer running: <reason>.`